For Terraform to manage an `anthropic_beta_agent` or `anthropic_skill` on the Claude API, its credential has to act in a single workspace. The beta `anthropics/anthropic` provider accepts four kinds for such Managed Agents resources. Without a key, there is the plain `ant auth login` sign-in or a federation profile scoped `workspace:developer`. With a key, it is either scoped to the workspace, or it is an unscoped API key (not an Admin API key, provider 0.2.0 onward) paired with `workspace_id`:

```hcl
provider "anthropic" {
  organization_id = var.organization_id
  workspace_id    = var.workspace_id
}
```